**Q: One of our engineers may have pasted the key for our Claude Code self-hosted environment somewhere it shouldn't be. Do we just issue a new one like a normal rotation?**

No, treat it as a separate case. A self-hosted environment (public beta on Team and Enterprise plans) runs Claude Code cloud sessions on your organization's infrastructure, and its runners start with an environment secret, which the admin UI labels an environment key. There are three reasons to replace that secret: you suspect a leak, you lost it, or you want to rotate it. Loss and planned rotation follow the ordinary steps, where an Owner issues a new key and later revokes the old one. A suspected leak like yours follows the suspected-compromise steps in Claude Code's "Deploy to production" guide instead.